**I keep hearing that engineers at big firms build their own AI agents. Do you know what kinds JPMorganChase's engineers have made?**

Anthropic named two kinds in its November 9, 2026 article on JPMorganChase's rollout of Claude Code: pull request review agents and self-healing agents. These were examples from a broader pattern, in which the firm's engineers were building agents of their own and sharing what works. In the same report, Anthropic said that teams at JPMorganChase were also modernizing legacy systems.